Roles in Claude Enterprise gate every action in organization settings. Each member holds one: either a built-in role or a custom role that the organization defines. The four built-in roles are Primary Owner, Owner, Admin, and User. The exact capabilities attached to each built-in role shift as the product evolves, so the Roles and permissions help article is the place to check the current capability matrix.